**Q: I registered a webhook endpoint in the Anthropic Console and my Claude Managed Agents sessions run fine, but the endpoint never gets a single event. No errors either. What would you check?**

A: Check for a workspace mismatch. Anthropic webhooks are workspace-scoped, so an endpoint registered in the Console receives events only for sessions in that same workspace. With credentials from workspace A and an endpoint registered in workspace B, you get zero deliveries, silently. The Slack bridge's setup notes in Anthropic's claude-quickstarts repository give the fix: match the workspace picker on the Webhooks page to the Workspace column on your API key, or to the workspace that `ant auth login` signed you into.